**Colors mods for the Desktop app's Code tab**

A colors mod is a Claude Code mod (a plugin with a manifest, a `hooks.json`, and a code file) that changes the colors of the Code tab in the Claude Desktop app. There are two ways to get one: ask Claude to write it, or write it yourself. Each way requires Claude Code v2.1.324 or later in the Code tab, so check the version there before you begin. The mod has no effect on Claude Code in the terminal, which keeps its own colors.